**Can Claude forward an Outlook email with a PDF attached?**

No. Through the Microsoft 365 connector, Claude can't forward a message that has attachments. Two related limits apply as well: Claude can't attach files to the drafts it creates, and it can't send a draft that has attachments. Forward or send those messages from Outlook yourself.

These limits hold even when you have write actions, the connector's ability to make changes such as sending mail. For example, Claude can draft a reply about a vendor contract, but it can't add the contract file to that draft, and once a draft has an attachment, you send it from Outlook.